# Test plan: four cases to add for Claude Platform admin integrations

Fixtures recorded before late December 2026 miss several behaviors. Each case below names the change and what the test should assert.

**Case 1: null report fields.** On December 22, 2026, Claude Enterprise cost and usage reports began allowing `null` in `model`, `product`, and `context_window`. It applies to data from November 1, 2026 (UTC), in the Usage and Cost Analytics API and in the Claude Enterprise Analytics API. This Python test uses a local helper on an already parsed row:

```python
def label(row, field):
    value = row[field]
    return "unspecified" if value is None else str(value)

def test_null_fields_are_accepted():
    row = {"model": None, "product": None, "context_window": None}
    for field in row:
        assert label(row, field) == "unspecified"
```

**Case 2: file ID prefixes.** Until December 11, 2026, a bug made the Compliance API's generated-file download and metadata endpoints answer IDs beginning with `claude_file_` with a 400 `Invalid claude_gen_file_id format` error, so exports could miss files. On December 28, 2026, Anthropic reported that the endpoints accept every ID in a chat message's `generated_files` array. Integrations that send those IDs need no change, so assert only that every ID in the array gets sent.

**Case 3: empty preferences.** The Compliance API's user preferences endpoint, in beta, started withholding some members' saved instructions on January 5, 2027. It affects some members who were part of a domain claim or started moving their personal account's data into an organization, and they look instruction-free even after saving new instructions. Assert that an empty result isn't reported as proof that none exist.

**Case 4: plugin versions.** A gradual rollout announced January 7, 2027 lets Git-synced updates to member-owned plugins wait for a content scan while the member keeps their version. Assert that Plugins API code doesn't report the newest version as the served one.